**Who looks after an MCP extension**

No Model Context Protocol (MCP) extension may go without a named person responsible for it: at least one is mandatory. To find these people, read `MAINTAINERS.md` in the extension's repository. The Core Maintainers choose them, usually from the Working Group's leads or the Interest Group's facilitators for the group tied to that extension. SEP-3392, the Extension Lifecycle process proposal created 2026-09-25 and now Final, calls such a person an Extension Maintainer.